**Telemetry that names the user and goes to your own collector**

An organization that wants records from Claude Desktop on third-party (3P) in which the user is identified directly can receive them in a collector it runs itself. These records go to that collector rather than to Anthropic. The feature that delivers them is the app's OpenTelemetry export, and the key to look up for user attribution in that export is named `endUserAttribution`.